**How far a Claude Code `.env` deny rule reaches**

Blocking reads of `.env` files in Claude Code can be done at two scopes. For the whole filesystem, anchor the rule at the root with `Read(//**/.env)`. For the current directory and everything below it, plus each additional directory on v2.1.325 or later, the filename alone is enough, since bare filenames match at every depth. That narrower scope misses a `.env` in a different project or one above all the directories the rule anchors at. It can be written as `Read(.env)` or `Read(**/.env)`, with the same result.

```json
{
  "permissions": {
    "deny": [
      "Read(//**/.env)"
    ]
  }
}
```